The amendment-history skill, part of the commercial-legal plugin in Anthropic's claude-for-legal repository, covers the case where document order was inferred rather than confirmed by the user. It tells Claude to place a confidence note at the top of the output, but only where the order is uncertain. The template reads: "Order inferred from document titles — one item I was less certain about: [specific document]. Confirm if this affects your review."